Getting a hesitant agent to work autonomously again takes specific edits to its context. A leftover "never retry" in memory keeps being obeyed until someone deletes it. A validation condition like "stop and review at the first error" can block progress unless it is dropped or narrowed. General encouragement to act more freely is too vague, so the routine approval-free steps are named one by one, and exceptions to rules are written out. Together these four edits counter accumulated caution in Claude Fable 5.2, alongside a developer-run confirmation step kept for risky or irreversible actions.